**Q: We've stacked several latency tricks on our Claude API app. Which kinds might not coexist with a message thread?**

A message thread lets later calls in a conversation send only their new messages, and it holds part of the request fixed. Two kinds of technique clash with that.

The first changes a setting mid-conversation: a model router, a top-level change of effort or thinking, or an edit to `system` or `tools`. The second sends one call twice: a hedged request (a duplicate fired when the original is slow) or a client retry.

List every latency technique your app uses and check each one against the thread's field rules and its unsupported features before combining them.